Anthropic's Prompt Engineering Interactive Tutorial, part of the anthropics/courses repository on GitHub, states four things that a learner will be able to do after completing it. The first is to master the basic structure of a good prompt. The second is to recognize common failure modes and learn the '80/20' techniques to address them. Understanding Claude's strengths and weaknesses is the third, and building strong prompts from scratch for common use cases is the fourth.